**Q: How long does Claude Code give a plugin's language server to start? I figured there's a built-in limit of a minute or so.**

There is no limit unless you set one. The optional `startupTimeout` field in an `lspServers` config is the number of milliseconds to wait for the server to answer the initialize request, and it must be a positive integer. With the field unset, Claude Code waits until the server answers. With it set, Claude Code stops a server that exceeds it.

```json
{
  "lspServers": {
    "go": {
      "command": "gopls",
      "args": ["serve"],
      "extensionToLanguage": { ".go": "go" },
      "startupTimeout": 30000
    }
  }
}
```

This example allows 30 seconds. The `restartOnCrash` field, which defaults to `true`, controls whether the server restarts after a startup timeout.